Sessions have stopped appearing for a nightly cron job in Claude Managed Agents (beta), yet the list of failures shows nothing new. One cause fits this pattern: the agent behind the scheduled deployment was archived or deleted. Either action gets the deployment archived (immediately for an archived agent, at the next scheduled trigger for a deleted one) and ends session creation without leaving a deployment run record. An archived subagent is a different case, since it does produce a failed run, with `agent_archived_error`.